**Briefing: Who Is Responsible for What in the Schwab Advisor Services Connector**

The Schwab Advisor Services connector links Schwab Advisor Center® information to Claude. The disclosures in its listing describe the roles of four parties.

**Schwab Advisor Services™.** This business serves independent investment advisors and Charles Schwab Investment Management, Inc. ("CSIM"). What it provides to them is custody, trading and the support services of Charles Schwab & Co., Inc. ("Schwab"), member SIPC.

**The connector.** Schwab states that the Advisor Services connector is not an AI model. Advice, recommendations and responses are not generated by the connector itself. Its role is that of a connection layer: authorized users use it to retrieve authorized Schwab data, which is transmitted to approved third-party tools and AI services.

**Third-party providers and AI tools.** These are independent from Schwab. The disclosure says that they "are not operated, supervised, endorsed, or recommended by Schwab." Data may be sent to approved third-party tools and AI services, yet Schwab does not endorse or recommend those tools.

**The user.** Because AI-generated outputs may be inaccurate or incomplete, as the listing warns, the user carries sole responsibility for reviewing and verifying all responses and information.

Schwab directs readers to SchwabAdvisorCenter.com for additional disclosures, terms and information.